Anthropic's Zero Trust for AI agents guide reports that three governments have already published Zero Trust guidance: the United States, the United Kingdom and Australia. It adds a deadline for one of them, stating that the US requires all federal agencies to adopt Zero Trust by 2027. The guide raises these points while discussing regulated industries and compliance requirements.